Printing only the new agent text after rejoining a Claude Managed Agents session in Go takes a lookup before each event is handled. If the ID is in the set built from the session's history, the loop continues; otherwise the ID joins the set and a type switch follows. Agent text arrives as `anthropic.BetaManagedAgentsAgentMessageEvent`, whose `Content` blocks carry `Text`. The stream from `client.Beta.Sessions.Events.StreamEvents` supplies `Next()`, `Current()` and the closing `Err()` check.

```go
live:
for stream.Next() {
    event := stream.Current()
    if _, dup := seen[event.ID]; dup {
        continue
    }
    seen[event.ID] = struct{}{}
    switch event := event.AsAny().(type) {
    case anthropic.BetaManagedAgentsAgentMessageEvent:
        for _, block := range event.Content {
            fmt.Print(block.Text)
        }
    case anthropic.BetaManagedAgentsSessionStatusIdleEvent:
        if event.StopReason.Type != "requires_action" {
            break live
        }
    }
}
if err := stream.Err(); err != nil {
    panic(err)
}
```